When native iOS code receives the plain string `'close_web_vc'` on the `zoomLiveSDKMessageHandler` message handler, the message has come from Zoom Campaign SDK web content through the injected bridge shown in the partner-built Zoom plugin's virtual-agent examples. No JSON and no event payload travel with it; the literal string is the whole message. The piece of JavaScript responsible is the `exitHandler`:

```javascript
exitHandler: { handle: function() { window.webkit.messageHandlers.zoomLiveSDKMessageHandler.postMessage('close_web_vc'); } }
```